Host setup for a self-hosted Claude Managed Agents (beta) worker whose sessions attach memory stores includes one filesystem step. The worker's user must be able to create a directory for each store under `/mnt/memory`. Creating the parent path and handing it to that user takes one line:

```
mkdir -p /mnt/memory && chown <worker-user> /mnt/memory
```

A worker that lacks this permission can't mount the store and fails the work item. The same line is the fix when its log says `the worker host must make this mount path writable`.